Skill and plugin security scanning in Claude Enterprise doesn't reach back to existing content when it's turned on. The versions of skills and plugins that the organization already has at that moment aren't scanned, and they keep working. Once an upload, an edit, or a sync replaces one of them, the replacement version is scanned for signs of misuse.